**What exactly does each subagent receive when estate-and-tax-brief dispatches a read, and why so strict about tool names?**

In Anthropic's Claude for Financial Advisors plugin, the estate-and-tax-brief skill tells Claude to give each `claude-for-financial-advisors:source-extract` subagent the household identity, the one system to query, the field schema, the time window where the read is time-bounded, and every tool name found for that system. Names must be passed exactly as written, never a guessed prefix or the system's name in a tool's place, because a read calls only the tools it is given, by exactly those names. Where one system serves two reads, as Wealth.com serves the estate plan and the tax look-back, each read gets the whole tool list and decides which tools to call.